To show a person the approval page in the Claude Platform OAuth beta, an app uses `https://auth.claude.com/oauth/authorize`, the authorization endpoint. Pushing the authorization parameters beforehand is done at `https://auth.claude.com/v1/oauth/par`, the pushed authorization request (PAR) endpoint. Tokens come from `https://auth.claude.com/v1/oauth/token`, and revocation happens at `https://auth.claude.com/v1/oauth/revoke`. Work on user profiles, and any request that bills a customer, goes to a different host: the Claude API at `https://api.anthropic.com`.